**Worked Example: Reviewing a Draft MCP Evaluation**

Suppose an author has drafted an evaluation for an MCP server, a set of questions that a language model must answer with the server's tools. The author now reviews it under the MCP Server Evaluation Guide in Anthropic's mcp-builder skill. The draft includes two pairs that the guide itself uses as poor examples:

```xml
<qa_pair>
   <question>How many open issues are currently assigned to the engineering team?</question>
   <answer>47</answer>
</qa_pair>
<qa_pair>
   <question>List all the repositories that have Python as their primary language.</question>
   <answer>repo1, repo2, repo3, data-pipeline, ml-tools</answer>
</qa_pair>
```

Verification begins with reading the XML file to understand its schema. The author then loads every task and personally solves it with the server's tools, collecting correct answers so that wrong ones in the file can be replaced.

For the first pair, replacing the number would not fix the problem. The count shifts whenever an issue is created, closed or reassigned, because the question rests on "current state" rather than stable data. It needs to be rewritten.

In the second pair, the trouble is form. A model could find the right repositories and return them in another order, or as a JSON array, or one per line, and direct string comparison would have difficulty confirming the match. The guide's remedy is a specific aggregate or a superlative, so the author could ask how many such repositories there are or which has the most stars.

Suppose a third task turns out to need a WRITE or DESTRUCTIVE operation. The guide has the author flag that operation and remove the `<qa_pair>` from the file.